**Stacking regional revenue bars with `bottom`**

To pile four regions into one bar per year, Anthropic's initiating-coverage skill (equity-research plugin, `anthropics/financial-services` repository) starts each layer where the lower ones end. North America is drawn first, then Europe, Asia-Pacific and Rest of World, each with matplotlib's `ax.bar` at width 0.6 and a `bottom` equal to the running total below. The top layer therefore adds three arrays, as shown here. The result is "Figure 4 - Revenue by Geography (2020-2029E)" of Task 4, stored as `chart_04_revenue_by_geography_stacked_bar.png`.

```python
p4 = ax.bar(x, rest_of_world, width,
            bottom=np.array(north_america) + np.array(europe) + np.array(asia_pacific),
            label='Rest of World', color='#d62728')
```